Before spending resources on production, Anthropic's marketing teams want to know which messaging resonates with their target audiences. They find out by trying several messaging approaches during campaign planning, which depends on having many creative variations available fast. Anthropic says those variations are generated by Claude.